While testing a log-analysis helper for a telecom operations team, a developer asks her agent to list the files in the working directory. The answer looks nothing like the project folder on her laptop, where her Python script runs.

The listing comes from elsewhere. On a self-hosted Claude Managed Agents server, built-in tools such as `bash` execute on a worker that serves the session's environment. Her script creates the session, and the `environment_id` that it passes to `client.beta.sessions.create` in the Python SDK names that environment.

To see which environment an ID belongs to, she runs this in the terminal pointed at her server:

```bash
ant beta:environments list
```

It prints every environment's name and ID. To get her logs to the agent, she moves them into the session through the sandbox's working directory or the Files API.